Having just cloned anthropics/anthropic-sdk-csharp, the official C# SDK for the Claude API, a freelance developer wants to know which commands the project expects him to use and what to run before he pushes.

The repository's CLAUDE.md names five entry points, written as `./scripts/{bootstrap,build,test,format,lint}`, and refers to CONTRIBUTING.md for more on them. The `build` script compiles two solutions, `Anthropic.sln` and `examples/Anthropic.Examples.sln`, so the example projects get compiled along with the main solution.

His change touches a C# file and a project file. The guide asks contributors to run `format` and `lint` before pushing changes to either kind of file:

```bash
./scripts/format
./scripts/lint
```